REVIEW.md is the code review instruction file in the anthropics/anthropic-sdk-java GitHub repository, home of the Anthropic SDK for Java. It lists the problems a reviewer should report as Important, in addition to functional bugs, and the things a reviewer should not report. A generator writes most of the file. Rules for reviewing the repository's hand-written code go under the heading "This repository's own rules", and a change anywhere else in the file belongs in the generator.